**`/verify` (Claude Code)**

`/verify` is a command you can run in a Claude Code session once Claude says it is done. It has Claude build the app, run it, and look at the result. Because this involves the running application, it catches the kind of problem that tests and typechecks miss.

```text
/verify
```